**I figured the API key alone always tells Claude which workspace I mean. I've just switched my Java app to a personal key scoped to our organization. Anything else to set?**

Yes, the key isn't enough in that case. When the Anthropic Java SDK authenticates with a personal key or a service account key that is scoped to the organization, you have to supply the workspace ID yourself. It goes in a request header named `anthropic-workspace-id`.

So your client still receives the key the usual way, through `ANTHROPIC_API_KEY`, the `anthropic.apiKey` system property or the builder's `apiKey()` method, and requests to the Claude API additionally carry `anthropic-workspace-id` set to the target workspace's ID. The Java SDK offers a per-request option for selecting the workspace.